Prompt caching on Claude Platform reduces two things, cost and latency, and it does so by caching prompt prefixes. It does not operate in isolation from context editing, the beta feature (header `context-management-2025-06-27`) that selectively clears tool results and thinking blocks from conversation history before the prompt reaches Claude. Context editing interacts with the prompt cache, so a developer who uses both features on the Messages API should take that interaction into account.